**Old-model cells in round 0: two uses**

Old-model cells are the one or two cheap eval runs that the round-0 diagnostic of a Claude cost search makes on the app's existing model at a different effort. Their first use is measuring effort sensitivity, one of the diagnostic's three signals. Their second use comes at the cost-plausibility screen, which decides which model tiers belong in the grid. The screen projects each candidate tier's low-effort cell as that tier's token prices times a low-effort billing texture (the profile of billed tokens), and these cells supply that texture.